**Already paying for Pro and curious about the terminal**

Ben runs a one-person web design business and has a Claude Pro subscription. He has been pasting code back and forth between a chat window and his editor, assuming that Claude Code was unavailable on his plan.

That assumption went out of date with Claude Code 1.0.11, released on June 4, 2025, which made Claude Code usable with a Claude Pro subscription as well. Ben can use the plan he already has, provided `claude --version` shows 1.0.11 or later.

The same release added a slash command for smoother switching to Claude Max plans. If Ben later decides to move from Pro to Max, he types it at the Claude Code prompt:

```
/upgrade
```